**Eedi plugin for Claude: just two tools, right?**

Correct. The Eedi plugin, listed in the Claude marketplace on claude.com, provides two tools, named `search_questions` and `get_questions`. The plugin exists to give Claude access to Eedi's math questions, which Eedi calls Diagnostic Questions, and its listing says it helps users find questions aligned to their topics and standards and build sets of quizzes. Those two names, `search_questions` and `get_questions`, make up the full list under the Tools heading on Eedi's marketplace page.